Anthropic's article "How to scale agentic coding across your engineering organization" advises running tests after each step and reviewing the changes before moving on. Claude Code can help analyze test results, but scope should expand only after current functionality works. New requirements are added gradually, tests first and then code to pass them, which prevents scope creep and maintains quality. The article prefers focused commands, such as "write tests for user registration" followed by "implement the registration logic to pass these tests," over requesting everything at once.